**What slash commands do Claude's financial services plugins give me for analyzing a single company?**

After you add Anthropic's financial services plugins to Claude, you can call their Skills (packaged workflows) by typing "/" during a session. These four take a company as input:

```
/comps [company]
/dcf [company]
/earnings [company] [quarter]
/one-pager [company]
```

`/comps` runs a comparable company analysis, and `/dcf` builds a DCF (discounted cash flow) valuation model. `/earnings` is the one with a second argument, the quarter, and it generates a post-earnings update report. `/one-pager` creates a one-page company profile. Replace the bracketed placeholders with your own values. The analysis is AI-generated, so a qualified professional should always review it before it is used in decision-making.